**`docker`, TLS and `ssh` failures under Bash sandboxing**

Three kinds of failure in Claude Code's Bash sandbox share one remedy. On macOS, `terraform`, `gcloud`, or `gh` may fail TLS verification. `docker` commands may fail. A database client, `dig`, or `ssh` may print `Could not resolve host`, `Operation not permitted`, or `Network is unreachable`. In each case, run the program unsandboxed; for `ssh`, `dig`, and database clients, add a matching pattern to `sandbox.excludedCommands`. Such a command reaches whatever files and hosts the user can, so keep the pattern tight.